Dele has just taken over administration of a research lab's Claude API setup. Going through his predecessor's scripts, he finds objects whose `type` is `"memory_store"` and IDs beginning with `memstore_`. He wants to know what they hold and how far they reach before he changes anything.

A `memory_store` is a named container for agent memories. It belongs to the beta part of the Claude API, and it is scoped to a workspace. So each object that Dele found is a place where agent memories are kept, it carries a name, and its scope is one workspace.

One of the scripts calls `POST /v1/memory_stores/{memory_store_id}/archive`. Dele leaves it alone until he has asked the researchers which stores they still rely on, because archiving is irreversible.